`total_cost_usd` is the name that version 0.0.13 of the Python Claude Code SDK gave to the cost field in API responses. It replaced the earlier name `cost_usd`. The library was later renamed the Claude Agent SDK, in version 0.1.0. Release 0.0.13 also updated the SDK's MCP (Model Context Protocol) types to align with what Claude Code expected.